Suppose an operator wants a message in their inbox whenever an agent gets paused or new high-risk sessions turn up in a daily check. On self-hosted Claude Managed Agents, the feature that sends those messages is risk detection. Order matters: first connect the server to an SMTP server so that it can send mail, and only then enable risk detection. The email setup is a one-time job at the server level.